# Listing Claude Tag Bundles: the method and its response

The Claude API's beta organization API for Claude Tag includes a method named List Bundles. It reads the Bundles that belong to an organization, and it is called with `GET /v1/organizations/claude_tag/bundles`.

Two rules decide what comes back. The first is order: Bundles are sorted by `created_at`, with the newest first. The second is scope: a Bundle that Claude Tag manages for itself is not listed, so the result should not be read as a count that includes those Bundles.

The response body has two fields. `data` is an array of `BetaClaudeTagBundle` objects, namely the Bundles on the current page, again newest first. `next_page` is either a string or null. As a string it is the cursor for the following page, and null marks the last page.

An example 200 response, with placeholder values, shows the shape:

```json
{
  "data": [
    {
      "id": "id",
      "created_at": "2019-12-27T18:11:19.117Z",
      "description": "description",
      "display_name": "display_name",
      "instructions": "instructions",
      "type": "bundle",
      "updated_at": "2019-12-27T18:11:19.117Z"
    }
  ],
  "next_page": "next_page"
}
```

The Bundle object in this example carries seven fields. Two of them, `created_at` and `updated_at`, are timestamps in the form `2019-12-27T18:11:19.117Z`. `type` holds the value `"bundle"`. The other four are `id`, `display_name`, `description` and `instructions`. Sorting uses `created_at` and not `updated_at`, which means the first entry of the first page is the most recently created Bundle among those listed.